**Q: For a Claude coding agent, when in the task does consulting the advisor actually pay off?**

Two moments matter most. The advisor tool (beta, `advisor_20260301`) lets a lower-cost executor model get guidance from a stronger model that reads the transcript. On coding and agent tasks, it delivers higher intelligence for similar cost when its advice cuts down the total number of tool calls and shortens the conversation.

The first useful moment is early, once the executor has done a few exploratory reads and those results are in the transcript. The second applies to difficult tasks: one last call after files have been written and test output has come back, so the advisor can see both. These two timings are what drive the improvement.